**`.currentMessage`, `.messages` and `.controller` on `MessageStream`**

These three members expose the state of a `MessageStream`, the object returned by `anthropic.messages.stream()` in the Anthropic TypeScript SDK. `.currentMessage` returns the current state of the message that is being accumulated, or `undefined` if there is no such message. `.messages` is a mutable array of all messages in the conversation. `.controller` is the underlying `AbortController` for the runner.

```ts
// stream is the result of anthropic.messages.stream({ … })
console.log(stream.currentMessage); // may be undefined
console.log(stream.messages);
stream.controller.abort(); // equivalent to stream.abort()
```